Grants.gov is where the grant-rfp-writer skill in Anthropic's Small Business plugin points for federal discretionary grants. The skill's opportunity-sources reference says to filter it by eligibility category, CFDA or Assistance Listing number, and agency. The reference also lists agency grant pages and forecasts, noting that many agencies publish a forecast months before the notice. It rates that lead time above anything else on its list, as the only way to prepare rather than react.